**Finding what Claude's script printed**

To see the printed output of a finished script in programmatic tool calling on the Claude API (tools invoked from code, with code execution version `code_execution_20260120` or newer), read `stdout`. Next to it are `stderr`, a `content` array and `return_code`, which is 0 in the successful run below:

```json
{
  "type": "code_execution_tool_result",
  "tool_use_id": "srvtoolu_abc123",
  "content": {
    "type": "code_execution_result",
    "stdout": "Top 5 customers: [{'customer_id': 'C1', 'revenue': 45000}, ...]",
    "stderr": "",
    "return_code": 0,
    "content": []
  }
}
```

All four fields belong to the object nested in the block's `content`, whose type is `code_execution_result`.